Code that serializes unset values as `null` runs into an error when it writes an environment-variable credential to a Claude Managed Agents vault. The API wants an unused location object, or an unused `header` or `body` field, left out of the request, and it answers an explicit `null` with 400. The same status comes back for any create or update whose result has both locations off. Creating with only `{"body": false}` is one such request, because the omitted `header` defaults to `false`. These checks guard `injection_location`, the setting for where the secret is substituted.